An organization that wants Claude's code changes checked for vulnerabilities beyond one person's machine or one repository can have an administrator enable the check centrally. In Claude Code, this is done through managed settings: the administrator sets `enabledPlugins` there to switch on the security-guidance plugin across the organization. The same key, placed in a checked-in `.claude/settings.json`, targets teammates' local sessions in just that repository.